Restore commands for self-hosted Claude Managed Agents on Kubernetes refer to the server Deployment by name, for example when scaling it to zero replicas, so look that name up first. Ask `kubectl` for the Deployment carrying the server role label and save the result as `$server`:

```bash
server=$(kubectl -n cma-server get deployment -l anthropic.com/role=server -o jsonpath='{.items[*].metadata.name}')
echo "$server"
```

Blank output is a sign to check which cluster `kubectl` is using before you continue.